`thinking` configurations do not necessarily transfer between Claude model tiers. A cheaper tier may reject the configuration that an application's current code sends. Before switching to a lower tier for cost reasons, confirm which parameters and which effort levels that tier supports, and include the existing `thinking` settings in that check. The confirmation comes ahead of resetting effort to the new tier's default and re-sweeping against the eval.